Beta types in the Claude Java SDK often carry a `Beta` prefix, which makes it tempting to guess that the beta builder's method for content blocks has one too. It does not, and `addUserMessageOfBetaContentBlockParams` is a mistake. For `client.messages()`, the list holds `ContentBlockParam` items. For `client.beta().messages()`, it holds `BetaContentBlockParam` items such as `BetaContentBlockParam.ofImage(BetaImageBlockParam.builder()...build())`. Either list is passed to a method with one shared name, `.addUserMessageOfContentBlockParams(...)`.

```java
// non-beta builder
.addUserMessageOfContentBlockParams(List.of(
    ContentBlockParam.ofText(TextBlockParam.builder().text("Hello").build())))
```